**Stream event types in the beta Claude Messages API**

`BetaRawMessageStreamEvent` is the union of events that the beta Claude Messages API (`POST /v1/messages`) sends in a streamed response. It has six members, told apart by their `type` value: `message_start`, `message_delta`, `message_stop`, `content_block_start`, `content_block_delta` and `content_block_stop`. The last three are the content block events, and each of them includes a numeric `index` field.

```json
{"type": "content_block_stop", "index": 0}
```